Claude Opus 4.7 showed clicking precision roughly on par with Claude Sonnet 4.6 in Anthropic's testing, as reported in the May 13, 2026 guide "Best practices for computer and browser use with Claude". Anthropic says the model's higher resolution budget, up to 3.75 MP per image, reduces how much a screenshot must be downscaled in the first place. The guide therefore describes Opus 4.7 as a strong choice for pairing Opus-level reasoning with strong click accuracy.